Kenji, who is on call for an internal platform, only cares about dreams whose status is `pending`. His script fetches the whole list and filters it afterward.

The Claude API's beta List Dreams endpoint, `GET /v1/dreams`, can filter on the server. Its optional `statuses[]` query parameter accepts `BetaDreamStatus` values, the set of statuses a dream can have, and returns only dreams with one of the statuses given.

```bash
curl -G https://api.anthropic.com/v1/dreams \
    --data-urlencode 'statuses[]=pending' \
    -H 'anthropic-version: 2026-10-21' \
    -H 'anthropic-beta: dreaming-2026-04-21' \
    -H "Authorization: Bearer $ANTHROPIC_API_KEY"
```

To match several statuses, Kenji repeats `statuses[]` once per value. Without the parameter, dreams of every status come back.